**Q: Does Anthropic have any training aimed at researchers? How long is it, and do I get a badge at the end?**

A: Yes. Claude Academy offers AI Fluency for Scientists, a course currently in beta. It is a structured program that teaches scientists how to approach their work in an AI-fluent way. The course has 40 lessons and takes about 3 hours in total. There is no completion badge, so finishing all 40 lessons will not earn you one. What you take away are things you build along the way, including a workspace where Claude already knows your research and a five-task benchmark for checking whether a new model is better at your work.